A new analytics project lands on Devraj's desk on Monday morning. Before he can answer a single question for his product manager, he needs a fresh database, the right tables in it, and a way for his scripts to connect.

Each of these steps falls within what the Prisma plugin for Claude Code does. The plugin connects to Prisma Postgres databases, and through conversational prompts a user can provision new instances, run schema migrations, execute SQL queries, analyze data and manage connection strings, which are the text values an application uses to reach a database. Devraj could start with a request from the plugin's own list of examples, "Set up this project with a new database in us-east-1", and later ask for results the way another example does: "Show me all users who signed up this week and their activity levels".